**Does a hook defined twice run twice in Claude Code?**

It depends on where the two definitions live. Repeating a definition across user, project and local settings files produces a single run. When one copy belongs to a plugin's `hooks/hooks.json` or to a skill's frontmatter, Claude Code doesn't fold it into the others and keeps it as its own entry. The collapsing into one run applies to identical hook handlers in settings files.